Connecting Claude Managed Agents to a Model Context Protocol (MCP) server reachable at a URL starts in the agent definition. Describe the server with a type of `"url"`, a name, and its address, then supply that description while creating the agent. In Python, the argument of `client.beta.agents.create` that receives it is `mcp_servers`.

```python
server = {"type": "url", "name": "my-tools", "url": "https://my-mcp-server.example.com/sse"}

agent = client.beta.agents.create(
    name="MCP Agent",
    model="claude-opus-5-6",
    mcp_servers=[server],
    tools=[{"type": "mcp_toolset", "mcp_server_name": "my-tools"}],
)
```